**Q: Mid-conversation I edited the system prompt, and now Claude Opus 5.6 gives me a 400 from the Claude API. Are those connected?**

They can be. When an app changes the system prompt, an earlier message or the tools (functions that Claude can use) during a conversation, Claude's saved thinking no longer matches the conversation. That saved thinking lives in the thinking blocks of Claude's earlier replies, which your app sends back with each new message. On some models, including Claude Opus 5.6, the API can then return a 400 error instead of a reply.

To avoid this cause of the error, keep all three the same for the duration of the conversation: every message in the list, including Claude's replies, the system prompt, and the tools.